Guessing a method name from its argument type leads Java developers astray on the Claude API's beta messages endpoint. Content blocks there are `BetaContentBlockParam` values, such as an image made with `BetaContentBlockParam.ofImage(BetaImageBlockParam.builder()...build())`. From that, `addUserMessageOfBetaContentBlockParams` looks like the natural call, but it is not the name. The beta `MessageCreateParams` builder in the Claude Java SDK, imported from `com.anthropic.models.beta.messages`, uses the same spelling as the non-beta builder. With `blocks` as a list of `BetaContentBlockParam` items, the call reads:

```java
.addUserMessageOfContentBlockParams(blocks)
```